**Minimum checklist for a multi-turn Python chat that uses the Claude API advisor tool?**

Two items. First, the advisor tool, which lets the request's model consult a second model, is in beta, so call the beta client and opt in:

```python
response = client.beta.messages.create(
    ...,  # model, tools, messages
    betas=["advisor-tool-2026-03-01"],
)
```

The equivalent HTTP header is `anthropic-beta: advisor-tool-2026-03-01`.

Second, carry the history forward whole. When you build the next turn, append the full `response.content` to `messages`. That includes every `advisor_tool_result` block, which is the block type that holds the outcome of an advisor consultation. Picking out only the text blocks leaves those results out, so append the complete content as it came back.